**Can Claude actually write an investment memo end to end, or does it just help with the wording?**

It can run the whole workflow in a single conversation. Once Claude is connected to your financial data platforms, you query them in natural language, Claude analyzes what comes back with source citations, and it generates a Word document ready for investment committee review. That replaces three manual steps: collecting data across browser tabs, copying metrics into spreadsheets, and formatting a document from scratch.

For example, with Daloopa and S&P Global connected, Claude pulls the data, calculates growth rates and margins, compares performance across competitors, and produces the memo file. The workflow uses capabilities available to Claude Enterprise customers, and the financial data connectors may require existing subscriptions or licenses with the underlying providers.